An admin at an online tutoring company has been told to "sign the safeguards agreement" so that the company can extend it to the schools using its Claude-based tutor. The tutor runs on Claude Platform on AWS, and he can't work out where the agreement lives.

The agreement is the set of terms for Enterprise Frontier Safeguards (EFS), and the way to it starts in the Claude Console. As an admin, he goes to the Grants or Programs page at `platform.claude.com/settings/grants` and clicks **Open Verification Portal**.

From there the instructions depend on the platform. He follows "Accept the terms on Claude Platform on AWS". An admin whose company uses Claude Models on Google Cloud (Anthropic managed) enters by the same page and button, then follows "Accept the terms on Claude Models on Google Cloud (Anthropic managed)". After accepting, he asks the Anthropic account team for the remaining EFS setup steps.